A genealogy site charts which permission rule handled each of its research agent's tool calls. A small slice of rows has no rule at all, some from long ago and some from this morning, and the developer is ready to file a bug.

Both groups are expected in Claude Managed Agents. The `evaluation` object, which names the policy behind a tool-use event's outcome, is left off in two cases. One is events recorded before the field existed. The other is when the agent names a tool that is not enabled in the session: the server refuses the call without evaluating any policy, so the event carries a denial and nothing more.

```json
{ "type": "agent.tool_use", "name": "web_fetch", "evaluated_permission": "deny" }
```

For this morning's rows, comparing the event's `name` with the tools enabled in the session shows whether the agent reached for one that was switched off.